Why does a tiny edit near the start of a Claude API request cause a long conversation to be written to the cache again? Cached content is reused only as far as the new request matches byte for byte from the beginning, and the request is read as tools, then system prompt, then messages. Everything downstream of the first differing byte is invalidated. This behavior is the byte-exact prefix match that Claude's prompt caching is built on.